**Q: I figured I could come back to the admin page later and copy the secret for our Claude Code self-hosted environment whenever I need it. And it's permanent, right?**

A: Neither is true. claude.ai displays the environment secret a single time, and the secret expires 365 days after creation. Copy it while you're creating the environment: on the creation wizard's second step, select **Copy environment key**. "Environment key" is the admin UI's label for the environment secret that your runner reads at startup.

A lost secret has to be replaced. An Owner opens the environment's **Configuration** tab on the **Cloud environments** page and selects **Issue new key**, then revokes the old key once the new one is rolled out to the runners. Self-hosted environments are in public beta on Team and Enterprise plans.